`read:members` is the Enterprise Admin API key scope for reading the members of a Claude Enterprise organization. With it, `GET /v1/organizations/users` returns the member list, ordered with the most recently added first, and `GET /v1/organizations/users/{user_id}` returns one member by ID. In the Anthropic Python SDK, with the Admin API key set in `ANTHROPIC_API_KEY`, the single-member read looks like this:

```python
import anthropic

client = anthropic.Anthropic()

user = client.organization.users.retrieve("user_01AbCdEfGhIjKlMnOpQrSt")

print(f"email: {user.email}")
print(f"role: {user.role}")
```